When an agent run fails in her invoice-sorting pipeline, a backend developer has been scraping the exception's text to guess the cause. She wants named values she can put in a log.

The Claude Agent SDK for Python raises `ResultError` when the Claude Code CLI reported a terminal error result and exited. The exception is a subclass of `ProcessError` and carries structured fields: `subtype`, `terminal_reason`, `api_error_status`, `result` and `errors`.

```python
from claude_agent_sdk import query, ResultError

try:
    async for message in query(prompt="Hello"):
        pass
except ResultError as e:
    print(f"Run failed: {e.subtype=} {e.terminal_reason=} {e.api_error_status=}")
    print(e.result or e.errors)
```

The same error result is also yielded as the final `ResultMessage` in the stream. If her loop records messages and her handler records the exception, one failure shows up in both places. The last line prints `result` when it has a value and falls back to `errors`.